**Comparison: four paths to Sentry and the authorization scheme each needs**

The Sentry autofix quickstart for Claude Managed Agents reads issues through Sentry's hosted MCP server, `mcp.sentry.dev`, with a credential from an Anthropic vault. The vault presents every MCP credential, `mcp_oauth` and `static_bearer` alike, as `Authorization: Bearer <token>`, and neither type has a field for another scheme. That constraint decides which paths work.

| Path | Token | Scheme | Outcome |
|---|---|---|---|
| Vault to hosted MCP server | Minted by the server's own OAuth flow | `Bearer` | Works unless the organization rejects user-bound tokens |
| Vault to hosted MCP server | Organization-issued | `Sentry-Bearer` only | The vault can't send it |
| Sandbox to Sentry's REST API | Org auth token | `Bearer` | Works, without MCP tools |
| Sentry plugin in Claude Code | OAuth session held by Claude Code | Vault not involved | Unaffected |

On the hosted server, `Bearer` means the OAuth-minted token. It is bound to the user who approved it and inherits that user's standing in the organization: SSO link, 2FA and membership.

An organization-issued token is an org auth token or an internal integration token, and it isn't tied to a user's session. The hosted server accepts it only as `Authorization: Sentry-Bearer <token>`. The scheme is a fixed property of `mcp.sentry.dev` that an organization does not configure. The Sentry triage quickstart has the same limitation.

The REST path uses an `environment_variable` vault credential and requires `sentry.io` in the environment's `allowed_hosts`. An agent built this way has no MCP tools and therefore no Seer, Sentry's root cause analysis. An earlier revision of the triage quickstart shows the pattern:

```bash
git show 97c825e:managed-agents/sentry/README.md
```